A new branch in the user's GitHub repository is where Claude pushes its changes on completing a task in a Claude Code cloud session, a session that runs on cloud infrastructure. The user receives a notification, can review the changes, and can then create a pull request directly from the interface. That pull request includes all of Claude's work, ready for review and for any additional changes the user wants to make.